Two colleagues on a data team compare laptops. Each has dropped the same uncommitted `.claude/settings.local.json` into a freshly cloned repository that neither has opened in Claude Code before. Kenji's machine honors the server approvals in that file immediately, while Amara's, updated more recently, doesn't apply them yet.

A Claude Code version difference can explain this. Before v2.1.207, Claude Code applied approvals for `.mcp.json` MCP (Model Context Protocol) servers from an untracked `.claude/settings.local.json` even in a folder the user had never trusted. From v2.1.207, the git check for whether that file is tracked runs only in a trusted folder, so in a never-trusted folder Claude Code waits for the trust dialog. The user's home directory, or a directory whose `.claude` is set as `CLAUDE_CONFIG_DIR`, is exempt.

Amara runs `claude` in the repository and accepts the workspace trust dialog so that her approvals apply.